A finance professor wants to show students how long a post-results research note runs and how its pages are divided. One worked specification is the earnings command in the equity-research plugin of Anthropic's anthropics/financial-services repository. It sets the earnings update report at 8-12 pages and 3,000-5,000 words. Page 1 is a summary with the rating and price target. Detailed results analysis fills pages 2-3, and key metrics and guidance take pages 4-5. The updated investment thesis goes on pages 6-7, with valuation and estimates on pages 8-10. A sources section with clickable hyperlinks comes last. The professor can add the README's caveat that the repository's outputs are drafts staged for human sign-off and do not constitute investment advice.